**Troubleshooting: running the Claude Cookbook image notebook**

This entry covers "Getting started - how to pass images into Claude", a Claude Cookbook tutorial published on March 3, 2024. It uses the Anthropic Python SDK to pass images to the Claude API in two situations: an image file stored locally, and an image for which you have only a URL.

**An import fails.** The notebook relies on three packages, installed in its first cell:

```
%pip install anthropic httpx IPython
```

Match the failing import to its job. `anthropic` provides the client that calls the Claude API. `httpx` downloads images from the web. `IPython` provides the `Image` class that shows a picture in the notebook.

**You want to confirm which picture you are working with.** Preview it before sending. The notebook does this for both kinds of input:

```python
from IPython.display import Image

Image(filename="../images/sunset.jpeg")  # local file
Image(url=IMAGE_URL)                     # image at a URL
```

Run each call in its own cell.

**The data from a URL might not be an image.** A failed download can return an error page, and code that encodes the response without checking would base64-encode that page in place of the picture. Base64 here is the text encoding that the image block's `data` field carries. The notebook guards against the mistake by calling `raise_for_status()` between the download and the encoding:

```python
import base64
import httpx

image_response = httpx.get(IMAGE_URL, follow_redirects=True)
image_response.raise_for_status()  # fail loudly instead of base64-encoding an error page
IMAGE_DATA = base64.b64encode(image_response.content).decode("utf-8")
```

With that line in place, a bad download stops the cell before anything is sent to Claude.